**Q: I figured Claude Mythos 5.1 only gets task budgets on Anthropic's direct API. Do I have to avoid the clouds entirely?**

Some cloud platforms are open to you. Claude Mythos 5.1, along with Claude Mythos 5.2 and Claude Mythos 5, supports task budgets (beta) on the Claude API, on Claude Models on Google Cloud (Anthropic managed and Google managed), and on Microsoft Foundry hosted on Anthropic.

Two platforms do not list these three models for the feature: Claude Platform on AWS and Microsoft Foundry hosted on Azure. Claude Mythos Preview is the model that matches your assumption, since only the Claude API lists it for task budgets. The budget is an advisory token count for the agentic loop, set in `output_config.task_budget` on the Messages API with the beta header `task-budgets-2026-03-13`.